An unapproved application and an ended approval look alike in the Verification Portal for Anthropic's Enterprise Frontier Safeguards (beta): both display **Not eligible yet**. The way forward is **Apply again** once any stated waiting time has passed, or **Contact support** when the page gives no such time. Support is also the answer if you are approved but are working in an organization unable to accept the terms, a case the page words as **Setup isn't open for this organization yet**.